Lena is setting up a claims screening on her Mac, and the download of public billing rules stops with "Could not resolve host" for cms.gov. Her browser reaches the site without trouble, so she can't see what is wrong.

The fraud-detection skill in Anthropic's anthropics/healthcare repository explains this error. Fetching its reference data needs real network egress, meaning outbound access. A "Could not resolve host" message for cms.gov or oig.hhs.gov means the command sandbox is blocking the request, and the fetch must be re-run with the sandbox disabled. The fetch has a second requirement worth checking before she retries: `unzip` and `pdftotext` must be on PATH. `pdftotext` comes from poppler. The skill notes that both tools ship with most distros, and poppler can be installed this way:

```bash
brew install poppler
```